**Q: Quick check on the Claude beta browser toolset: after the left mouse button is held down, `left_mouse_up` is what lets go of it, correct?**

Correct. In the browser toolset of the Claude beta Messages API, the `left_mouse_up` action releases the left mouse button at a viewport coordinate. Its input type is `BetaBrowserLeftMouseUpInput`, and its `tool_use` block carries `name: "left_mouse_up"` and `toolset_name: "browser"`. The action is the counterpart of `left_mouse_down`, which presses and holds the left button at a viewport coordinate. Used as a pair, the two perform a custom drag: `left_mouse_down` begins the hold and `left_mouse_up` ends it.